**Q: We use Claude through Bedrock and Vertex with the Anthropic TypeScript SDK. When did `beta.messages.create()` show up for those platforms?**

Version 0.30.0 of the Anthropic TypeScript SDK (`anthropic-sdk-typescript`), released on 2024-10-22, added the `beta.messages.create()` method for both Bedrock and Vertex. The two platforms received it in the same release.

That release also made an API addition: it brought a new model and the computer use beta, identified as `computer-use-2024-10-22`. The date in the beta's name matches the release date, which makes 0.30.0 easy to place. Computer use was a beta feature when it appeared in that version.